Two tickets land on the desk of a developer at a fleet-maintenance company. In the first, a new staging server started without its secret set. In the second, a key is clearly being sent, yet one operation is refused. The app labels both "login failed".

On Claude Managed Agents (beta) endpoints these are separate errors. HTTP 401 with `error.type` set to `authentication_error` means the API key is invalid or missing. HTTP 403 with `permission_error` means the key lacks permission for the operation attempted.

The staging server fits 401, so the thing to check is that a valid key is sent, either in the `x-api-key` header or as `Authorization: Bearer <key>`. The refused operation fits 403, where the question is what that key is permitted to do. Splitting the label by status code sends each ticket in the right direction.